Marcus, who administers Claude Enterprise for a logistics firm, added a new skill to a plugin and uploaded the update. The request came back with a 409, although nothing the API listed for him used that skill's name.

This is the `skill_name_taken` error from Create Plugin Version (`POST /v1/organizations/plugins/{plugin_id}/versions`) in the Plugins API. It occurs when the Plugin sits in the organization's library marketplace and the new version adds a skill whose name matches an organization skill that this API does not list. That explains why Marcus saw no clash beforehand. The version is refused, `error.details.error_code` holds `skill_name_taken`, and `details.skill_name` gives the conflicting name, which tells him which skill caused the refusal.

Only Claude Enterprise organizations have the Plugins API; it excludes Claude Platform (Claude Console) organizations and those with HIPAA readiness enabled.